Blanket approval, veto or notice-only is the usual dispute over subprocessor changes in a Data Processing Agreement, which should disclose the current subprocessor list and define how it changes. A phrase like "and related purposes" expands scope without limit, whereas processing ought to be confined to defined purposes and documented instructions. A label such as "joint controller" may misdescribe the relationship, so the controller/processor designation needs to be clear and true to reality. These three checks are described in dpa-review, a skill of the privacy-legal plugin in Anthropic's claude-for-legal GitHub repository.